**The settings object of an MCP extension**

A settings object is the value stored under an extension's identifier in the `extensions` capability field of the Model Context Protocol (MCP). Every extension specifies the schema for its own settings object. An empty object, `{}`, indicates no settings. A client might send settings for the UI extension:

```json
"io.modelcontextprotocol/ui": {
  "mimeTypes": ["text/html;profile=mcp-app"]
}
```

A server can advertise the same extension without any:

```json
"io.modelcontextprotocol/ui": {}
```